**What can still go wrong with a strict tool call? I assumed any failure would raise an API error I could catch.**

That assumption doesn't hold. A call to a strict tool (`strict: true`) on the Claude API can miss in two ways: the input doesn't match the tool's schema, or the call names a client tool that isn't in the request.

On models later than Claude 5.5, the response can then hold fewer tool calls than you expected, with no error at all, so an exception handler has nothing to catch. In rare cases the response stops with `schema_enforcement_failed`; discard that response and don't run its calls.

The calls you do receive are covered by the guarantee when the stop reason is `tool_use`: each `input` follows its `input_schema`, and each `name` is valid.